**`items.tools.custom`**

`items.tools.custom` is the schema for a custom tool in the `anthropic_beta_agents` data source, part of the Anthropic Terraform provider (public beta), which manages Claude Managed Agents resources as code. It exposes four read-only attributes. Three are strings: `name`, `description` and `input_schema`. The fourth, `permission_policy`, is a nested set of attributes holding the permission policy for that tool.

```
items.tools.custom
  description        (String)
  input_schema       (String)
  name               (String)
  permission_policy  (Attributes)
```